Not every denial under the `auto` permission policy in Claude Managed Agents means that the server judged the call dangerous. The server may reach no determination and also not pause the call for your approval, for example when the organization has run out of credits or hit a spend limit. The tool-use event then shows top-level `evaluated_permission: "deny"` and `evaluation: {"type": "auto", "evaluated_permission": {"type": "deny", "reason_code": "indeterminate"}}`. The `indeterminate` code separates this case from a `high_risk` denial.